Marcus, a product manager at a sales-coaching company, has a wish list: transcripts of Zoom calls, short summaries, a read on customer mood, and a long-term store of past calls. He wonders whether a single capability could sit under all of them.

The Raw Recording guide in the Zoom plugin, a partner-built Claude plugin in Anthropic's knowledge-work-plugins repository, points to one. Raw recording captures unprocessed audio and video frames directly from the Zoom SDK for custom processing. The guide names four common use cases: meeting bots for transcription, custom recording pipelines, AI/ML processing such as sentiment analysis and summarization, and media archival solutions. Marcus's transcripts match the meeting-bot case. His summaries and mood reading match the two AI/ML examples, and his store of past calls matches media archival.